A bride calls Nadia's photography studio, annoyed that she never got the confirmation text that other clients received. The GoHighLevel automation seems to work for everyone else, so Nadia needs to know what happened to this one client.

Workflow Builder for GoHighLevel, a plugin in the Claude marketplace, includes a skill for single cases named trace-contact. According to the listing, it finds out why one person did not get a message from a GoHighLevel workflow, did not enter it, got stuck in it or left it. It is meant for questions about why a contact or customer did not receive a text. Nadia can name the client and ask why the message never arrived. For totals across everyone in the workflow, such as how many entered or finished, the plugin offers check-automation-results instead.